`web_search_20250305` and `web_fetch_20250910` are the basic versions of Claude's web search and web fetch tools, and they are the only versions that Microsoft Foundry deployments hosted on Azure support. Dynamic filtering, response inclusion and cache bypass are therefore unavailable on those deployments. A request with a later tool version gets a `400 Bad Request` error there, and it needs a deployment hosted on Anthropic.